**Two records that stay on: Access Transparency and the Compliance API**

Enterprise Frontier Safeguards (EFS), a beta feature, involves two recording mechanisms that differ in trigger and in reach.

**Access Transparency** records access by Anthropic personnel to the data it covers. Once on, it cannot be turned off. It starts one workspace at a time, and the triggers depend on the platform:

| Action on a workspace | Claude Platform | Claude Models on Google Cloud (Anthropic managed) | Claude Platform on AWS |
| --- | --- | --- | --- |
| Turn on EFS | Trigger | Trigger | Trigger |
| Attach a customer-managed key | Trigger | Trigger | Trigger |
| Turn off Anthropic Human Review | Trigger | Trigger | Not a listed trigger |

A company that offers EFS to its customers follows different Access Transparency rules, but only in the organization that carries those customers' traffic.

The third row becomes relevant after the EFS terms are accepted, because acceptance lets an Organization Admin turn off Anthropic Human Review. On Claude Models on Google Cloud (Anthropic managed), doing so for a workspace leaves Access Transparency permanently on there.

**The Compliance API** operates at the organization level. Accepting the terms turns it on, and it begins recording activity, for your organization and for every other eligible organization linked to your Verification Portal profile. An organization linked afterward can get it as well. In a Claude Console organization that has EFS, you cannot switch it off yourself. It does not extend upward to a parent organization or sideways to the parent's other organizations.

Platforms also differ over Business Associate Agreements (BAAs). A BAA with Anthropic rules out EFS on two other platforms, yet by itself it does not block EFS on Claude Models on Google Cloud (Anthropic managed). An organization with HIPAA readiness turned on, however, can't get EFS.